Following an old tutorial, a hobbyist building an astronomy observation planner looks for a place to type a fixed number of reasoning tokens for Claude Opus 4.7. She wants more deliberation on multi-night schedules and little on quick questions like moonrise lookups.

The tutorial describes extended thinking, the manual mode on earlier Claude models in which the developer sets `budget_tokens`. Claude Opus 4.7 uses a different mechanism called adaptive thinking. There the model itself decides how much to think, and the developer's control is the effort parameter, which steers that amount. On the Claude API, effort defaults to `high` for Claude Opus 4.7.

For her planner, then, the setting to adjust is effort. The two names refer to separate mechanisms: `budget_tokens` goes with extended thinking on earlier models, and effort goes with adaptive thinking.